**Using a beta feature inside a batch**

*My Go service already submits Claude Message Batches through `client.Messages.Batches`. Now I want a beta feature in one of them. Can I keep my current code and just add a flag somewhere?*

A flag alone won't do it, because the batch has to move to a different service. In the Claude Go SDK, a Message Batch that depends on a beta feature is sent through `client.Beta.Messages.Batches`, while `client.Messages.Batches` is the path for ordinary batches.

The types change along with the service: every batch type has a twin whose name starts with `Beta`, and the beta path uses those. For example, `MessageBatchNewParams` becomes `BetaMessageBatchNewParams` when you create the batch, and `MessageBatchGetParams` becomes `BetaMessageBatchGetParams` when you poll it. Plan to update your creation, polling and result-reading code together.